**Q: Custom data retention period on chats: does it reach Claude's memory too? What about projects?**

It does, under one condition. If a Claude organization has a custom data retention period that covers chats, that period also applies to current members' memory while the new unified Claude experience is on for the organization. A memory entry that hasn't been updated for longer than the period is deleted, and parts of an entry can be removed while the rest stays.

Project memory, the memory kept for a project, is the exception, because the chat retention period doesn't apply to it. Project memory is deleted when the project is deleted, including when the project is deleted under a data retention period that covers projects.